Halting a work item that has already been claimed from a self-hosted environment's work queue takes one request in Claude Managed Agents (beta). Send a `POST` to `/v1/environments/{environment_id}/work/{work_id}/stop`, where `work_id` identifies the item, and authenticate with the API key in the `x-api-key` header. This self-hosted operation goes by the name StopWork.